An engineer at a freight company maintains a shipment-tracking service written in Rust. He wants the service to call Claude to summarize delay notes, and he would like to stay in the language that the rest of the code uses.

The Claude changelog announced that the Rust SDK for the Claude API is available in public beta. An SDK, or software development kit, is a library for calling a service from a particular programming language. This one lets developers build with Claude in Rust using typed requests and responses, meaning that what the program sends to the Claude API and what it gets back are represented as Rust types. For his service, he would build the summary request and read the reply through those types. The release stage is public beta, which he should note when planning the work.